# Design note: three skills that watch customers and growth in the Claude Small Business plugin

The Claude Small Business plugin (Pro, Max, Ultra, Team and Enterprise plans) pairs each skill, a set of instructions for one task, with the tools it reads from. Three growth skills touch similar data but answer different questions.

`growth-pulse` gives the overview. Its output is a single page covering sales by channel, marketing results, customer reviews and three actions for the week. Its default tools are Gmail, HubSpot, Intuit Mailchimp, Intuit QuickBooks, PayPal, Shopify, Slack, Square, Stripe and TikTok Ads.

`review-reputation` concentrates on what customers say. It sorts reviews and feedback into themes, drafts replies to reviews and spots customers who have gone quiet. By default it reads Gmail, HubSpot, Monday.com, PayPal, Shopify, Square, Stripe, Zoho CRM and Zoho Desk.

`crm-autopilot` maintains the CRM. It updates records from emails, calls and meetings, and it flags deals that have gone quiet. Its defaults are Emergent, Gmail, Google Calendar, HubSpot, Monday.com, Notion, RingEX Chat, Salesforce, Trello, Zoho CRM and Zoom.

Two of these skills detect silence, and the difference lies in the subject: quiet customers are found by `review-reputation`, while quiet deals are flagged by `crm-autopilot`.

None of the tool lists is fixed. A business that uses another payment processor, accounting tool or CRM can point the skill at it when customizing the plugin, and the skill then reads from that tool.